Riders of a city bike-share service report broken bikes by sending photos. The one backend developer wants a model to describe the damage in each photo, find patterns in monthly ride data, draft service notices, and call the maintenance system's tools to open repair jobs. Each job is narrow and clearly defined.

Claude Sonnet 5.6 (`claude-sonnet-5-6` on the Claude API) matches this mix, because it is built for well-scoped coding, agent, and enterprise workloads. Its typical uses line up with the developer's needs:

- Damage photos call for visual understanding.
- Ride statistics call for data analysis.
- Service notices are content creation.
- Opening repair jobs is agentic tool use, where the model acts through tools.

Bug fixes and targeted code generation are also typical uses of Claude Sonnet 5.6, so the same model suits small repairs to the service's codebase.